**Q: I'm writing a prompt in Claude Code that mentions "ultracode" as a plain word, and it keeps launching a whole workflow. Can I stop that?**

Yes. Typing the keyword `ultracode` in a Claude Code prompt triggers a dynamic workflow because the Boolean setting `workflowKeywordTriggerEnabled` defaults to `true`. Set it to `false` and you can type the word without starting one:

```json
{
  "workflowKeywordTriggerEnabled": false
}
```

The key is accepted in any settings file: user (`~/.claude/settings.json`), project (`.claude/settings.json`), local (`.claude/settings.local.json`), or the managed settings that an organization deploys. If you would rather not edit JSON, open `/config` and change the row labeled **Ultracode keyword trigger**, which is the same option.